Hamid is ticking off his launch checklist for a Claude plugin that reaches his company's survey platform. The plugin already references his MCP server, the service he built and hosts so that Claude can get at survey data. His checklist has a single publishing line: submit the plugin.

It needs a second line. When publishing to Anthropic's directory at claude.ai/directory, the catalog inside Claude where people find and add both plugins and connectors, a developer should submit the MCP server as a connector too. This holds even when the plugin already references that same server.

Hamid's publishing step therefore has three parts: submit the plugin to the directory, submit its MCP server as a connector, and maintain the listing afterward. Anthropic checks each submission before it is listed.